One MCP server getting a token that a different MCP server accepts is the risk of sharing a realm when Keycloak handles grants from a self-hosted Claude Managed Agents deployment. Keycloak never checks the grant's `resource`, so the separation has to come from the realm layout. The rule is a dedicated Keycloak realm for each pairing of one deployment's agents with one single-tenant MCP server, and a further realm for every additional server or deployment.